**Q: I assumed a model only needs to search for things it has never heard of. Why would I prompt Claude Fable 5.1 to look up names it already recognizes?**

Recognizing a name differs from knowing its current state, and at `low` effort Claude Fable 5.1 is more likely than Claude Fable 5 to answer from memory. This system prompt nudge helps by covering both unfamiliar names and familiar ones from fast-moving fields:

```text
When a query centers on a name you do not confidently recognize, or recognize from a fast-moving area like AI models and developer tools where the landscape shifts within months, the name itself is the thing to verify: search before answering, and include the name as the user wrote it in at least one query alongside any reformulations. This holds even when you have some background on it — partial background is exactly what makes an out-of-date answer sound authoritative, so familiarity is not a reason to skip the search.
```